**Finding out when a batch was canceled or its results went away**

Two events in the life of a Claude Message Batch have their own nullable timestamps, both written in RFC 3339 datetime format on the `MessageBatch` object. Archiving a batch makes its results unavailable, and the moment this happened is stored in `archived_at`. The start of a cancellation is recorded separately. A batch for which cancellation was never initiated has no time specified for it, while one where it was initiated shows the time in `cancel_initiated_at`.